**Q: A colleague said Anthropic publishes something on GitHub that helps Claude with software architecture. What is it, and where would I find it?**

One such resource is the system-design skill. It belongs to the Engineering plugin in Anthropic's GitHub repository anthropics/knowledge-work-plugins, in the file engineering/skills/system-design/SKILL.md. The file is a set of written instructions for Claude, and its purpose is to help design systems, services and architectures and to evaluate architectural decisions.

The Engineering plugin is primarily designed for Cowork, Anthropic's agentic desktop application, and it also works in Claude Code. Its README gives these installation commands:

```bash
claude plugin marketplace add anthropics/knowledge-work-plugins
claude plugin install engineering@knowledge-work-plugins
```